**What an any-value tag key still refuses**

Accepting any value doesn't make a tag key accept every request in the project tags beta of the Claude Admin API. Asking for its values, or adding one, fails; put the value straight on the project instead. Sending a value that's archived on the list the key keeps fails as well, and the remedy is a different value. The first refusal is a `400` with `tag_key_not_list`, and the second is a `400` with `tag_value_archived`.